**Powering off a node to stop a sandbox pod**

Powering off the node's machine stops a self-hosted Claude Managed Agents sandbox pod on Kubernetes that still shows `Terminating` after its processes were killed. Such a pod's code can still run, with no time limit if its node isn't `Ready`. The power-off also ends the node's other pods. Their commands can run again, and all the node's sessions wait until the node is repaired or deleted. If you can't wait, power off the machine, and delete the node only after that.